Cleaning up old secrets for a chain of car dealerships, a developer finds two keys she can't place. One carries `read:org_audit`, the other `read:compliance_user_data`. Each dealership has its own Claude organization under one parent, and she wants to know whether these keys can open the messages that Anthropic flagged for review.

They might. Those are the flagged messages of Safety Cases, the cases served by the beta Safety Cases API on Claude Platform. In some organizations, keys with `read:org_audit` can read the flagged messages, and keys with `read:compliance_user_data` can too. This holds in some organizations, not all.

Their reach can also cross dealership lines: some of these keys reach the flagged messages of every organization under their parent organization. Her inventory of credentials that can see flagged messages should therefore account for both scopes.